**Q: My little functions for adding user and assistant messages take a string, and they've worked fine for chat. Can I keep them as they are when I add a tool loop on the Claude API?**

Update them first. Helpers written for plain text assume that every message is a string, but once tools are involved a message can hold multiple blocks, such as text, a tool request from Claude, or tool results from your server. Before you write the loop that handles repeated tool calls, change the helpers so that each one accepts three kinds of input: a string, a list of blocks, or a complete message object. The loop can then pass Claude's whole response, or a list of tool result blocks, to the same functions you use for ordinary text.